# Questions about the policy compiler in the Claude Cookbook moderation pipeline

**What does the compiler do?**
In the Claude Cookbook guide "Content policy enforcement with Claude", the compiler is the stage where Claude converts each clause of a written policy into JSON rules. The rules are expressed over the fields of the extraction schema, the developer's list of typed facts about content.

**How often does it run?**
Once per policy change. It is not invoked for individual pieces of content.

**What checks its output?**
A static validator examines the compiled rules, and compilation uses a repair loop driven by that validator.

**How does it know which field a clause refers to?**
It reads the field descriptions in the schema. Those same descriptions are the instructions Claude follows when extracting values at runtime, which is why they deserve the detail you would give a careful human reviewer.

**What about clauses that need judgment, such as "no one who looks under 25"?**
These become LLM assertions: fields judged by the model, which rules can then test.

**Can I add just one rule?**
Yes. The guide shows how to add a rule from a single sentence of plain English.

**What do I need in order to try it?**
The notebook needs Python 3.10+ and `ANTHROPIC_API_KEY`, either in the environment or in a `.env` file.

```python
%pip install -U "anthropic>=2.0.0" python-dotenv

from engine import evaluate, validate_document
from pipeline import compile_policies, compile_single_rule, extract_fields
```

It makes real API calls. Expect about a dollar and roughly 10 to 15 minutes with defaults, and double that with `RUN_FULL_EVAL=1`.